Homeowners ask a pest-control company's chat helper about baits, sprays and fumigation. It runs on Claude Haiku 5.5, and now and then a question produces no usable answer. The developer's code treats every response as a finished reply, and the developer expected the platform to pass such a question to another model automatically.

Claude Haiku 5.5 has safety classifiers, checks that can decline a request. When they do, the response carries `stop_reason: "refusal"`. There is no server-side fallback for this model, so the platform does not retry the request on a different model.

Handling the case falls to the application. The developer checks `stop_reason` on each Claude Haiku 5.5 response before displaying anything, and on `"refusal"` takes a path of the app's own, such as a short notice with the phone number of a technician.